A ferry operator's mobile app asks Claude Haiku 5.5 for the next departures and needs the reply as JSON to fill a timetable card. The developer supplies a tool that looks up live sailings and has thinking turned off. Now and then a well-formed card comes back although the server log shows no lookup.

This matches a known behavior: with thinking off, Claude Haiku 5.5 can skip a tool call that it needs when the output is JSON. For Claude API requests that combine JSON output with the developer's own tools, the setting to use is adaptive thinking.

```json
{
  "model": "claude-haiku-5-5",
  "thinking": {"type": "adaptive"}
}
```

The developer replaces the `disabled` type with `adaptive` on the timetable requests, since those are the ones that pair JSON output with the sailing lookup tool.